A model can remain available on Claude Platform after a successor has become current. One example is the Opus release of July 24, 2026, whose status is Active (legacy). Teams can keep using it, though Anthropic suggests they consider a move to Claude Opus 5.6, the current Opus model. The legacy model in question is Claude Opus 5, called on the Claude API as `claude-opus-5`.